**Q: Got a role ID. Which Python call lists that role's permissions?**

Call `client.beta.organization.rbac_roles.permissions.list(rbac_role_id, **params)`, a beta method in the Anthropic Python SDK. It lists the permissions of one RBAC (role-based access control) role by sending GET /v1/organizations/rbac_roles/{rbac_role_id}/permissions. The role's ID is the first argument, and the result is `SyncPageCursor[BetaRBACRolePermission]`, a cursor page whose items are permission objects. The method sits on the nested `permissions` resource, which is separate from `rbac_roles.retrieve(rbac_role_id)`, the call that returns the `BetaRBACRole` itself.

```python
permissions = client.beta.organization.rbac_roles.permissions.list(rbac_role_id)
# SyncPageCursor[BetaRBACRolePermission]
```